**`defaultShell` and `respondToBashCommands` in Claude Desktop's Code tab**

`defaultShell` doesn't decide the shell in a local session of Claude Desktop's Code tab. Commands that users type after `!` run in a shell that the app chooses: their login shell on macOS and Linux, and PowerShell on Windows. `respondToBashCommands` is also set aside there, because Claude responds to the output of `!` commands whatever its value. Both Claude Code settings still apply in the terminal and can be left set.